A subtitle-editing startup reruns its own evaluation after adopting a recommended prompt, and an engineer wonders whether the published improvement describes precisely the words they pasted.

It does not quite. The prompts belong to the advisor tool, the beta Messages API feature (type `advisor_20260301`) where an executor model consults a stronger advisor. Both the Claude Haiku 4.5 coding block and the Opus checkpoint block contain a Hard rule demanding an advisor call before the first write, edit or state-changing bash command. One sentence of that rule arrived after Anthropic took its measurements:

```text
Read-only orientation commands (ls, cat, grep, find) are not state-changing.
```

The reported gains therefore describe close variants that lacked this carve-out: roughly 7.5 percentage points of pass rate for Claude Haiku 4.5 on an internal coding benchmark, and roughly 7 to 10 points for Opus on under-calling tasks. The Opus result was roughly flat on a mixed workload.